**One container, two audiences**

A multi-turn app on the Claude Messages API may want two things from Claude's reasoning: something a person can read now, and something Claude can continue from on the next turn. People get a summary at most, and sometimes no text, since the raw reasoning is never returned. Claude gets the whole of it, preserved in encrypted form in a field named `signature`. Both pieces travel together, ahead of the answer, in the structure known as a thinking block.